**What does "Agentic Investing" mean on the Scalable Capital plugin page?**

On the Scalable Capital plugin listing in the Claude marketplace, Agentic Investing is the name for what connects your Scalable account to Claude. According to the listing, that link is made only once you have authorised it. After authorisation, the listing says, Claude can view your account information and place orders. Orders prepared through the plugin are still confirmed by you in chat and approved in the Scalable App on your phone, and the listing states that you bear the risks of investing.